**Q: Where could Claude's Research feature look for information originally, and did that ever widen?**

Research, Claude's capability for investigating a request and producing a report, launched with support for two kinds of sources: web search and Google Workspace. Anthropic expanded that data access on May 1, 2025, when it introduced Integrations, a way to connect your apps and tools to Claude. From that announcement on, Claude could also search any application you connect, in addition to the web and Google Workspace.